**Q: I set my effort level in Claude Code, switched models, and the level was different. A coworker says effort is remembered separately for each model. Is she right?**

She is. Claude Code 2.1.251 changed the `/effort` command to save your default effort level per model. Each model keeps its own setting when you switch, so the level you chose for one model is stored for that model and isn't a single global value.

To get the level you want on the model you switched to, run `/effort` while that model is active. When you switch back to the first model, it still has the default effort level you saved for it.